Getting a saved `manifest-fedstart.xml` manifest from a device to agency users takes an account that can deploy add-ins, signed in to the Microsoft 365 admin center for the agency's cloud. The file goes in through **Upload custom apps**, found under **Deploy a custom add-in** after the administrator selects **Show all**, **Settings > Add-ins**, **Deploy Add-in**, and **Next**. Once it is uploaded, the administrator picks who receives the add-in and selects **Deploy**. That sequence is the **Add-ins** page deployment of Claude for Microsoft 365, an Office add-in that Claude for Government offers in early access.